**New here: is adding `fallbacks` to the request body all it takes?**

*I'd like the Claude API to retry refused requests on another model. A teammate said it's one extra field.*

The field needs a beta alongside it. Server-side fallback is in beta, and the beta header value to send is `server-side-fallback-2026-07-01`. When a request carries `fallbacks` but no accepted `server-side-fallback` beta, it fails with a 400 `invalid_request_error`:

```text
fallbacks: Extra inputs are not permitted
```

That message has a second cause. A platform that doesn't take the `fallbacks` field returns the same text, so if the beta is set correctly and the error persists, look at where you're sending the request. On such a platform, use client-side fallback instead.